**Our self-hosted runner launches Claude Code through a wrapper script that appends `--append-system-prompt`. Anything to change after updating?**

Yes, the flag must change. Claude Code 2.1.281 (September 23, 2026) changed self-hosted runners to pass system prompts to Claude Code as private files instead of command-line text, so large prompts no longer fail the launch. A wrapper or `command` hook that appends one of the text flags must switch to its file counterpart:

| Flag appended before | Flag to use now |
|---|---|
| `--system-prompt` | `--system-prompt-file` |
| `--append-system-prompt` | `--append-system-prompt-file` |

For your wrapper, that means `--append-system-prompt-file`. Check any `command` hooks on the runner as well, because the same requirement covers them.